A project coordinator is working with his company's AI assistant on a status update, but the decisions he needs are scattered through his team's chat conversations. He asks whether the assistant can draw on that material so he can carry on from where he is.

For employees using Claude Enterprise and Slack, the answer is the Slack MCP. As described in Anthropic's Salesforce case study, originally published Oct 26 2026, the Slack MCP in Claude Enterprise lets employees pull Slack context into Claude and act on it directly.

The direction is what distinguishes it. The Slack MCP brings Slack context into Claude, so the coordinator works from Claude. Claude Tag, for which Slack was the launch partner, starts on the other side by letting teams hand work to @Claude in any channel. His task begins in Claude, so the Slack MCP matches it.